A developer building an accessibility checker for storefront websites wants Claude to run scripts in the page and wants her tool definitions cached. She is unsure which settings belong where in the request.

The browser use tool on the Claude API is a client toolset, one `tools` entry that declares a fixed set of member tools. Such an entry has three optional fields. `configs` adjusts individual members. `cache_control` sets a prompt-cache breakpoint and goes on the entry only, never on a member. `allowed_callers` accepts only `["direct"]`.

```json
{
  "type": "browser_toolset_20260801",
  "configs": {
    "javascript_exec": { "enabled": true }
  },
  "cache_control": { "type": "ephemeral" }
}
```

Here the `javascript_exec` member is switched on inside `configs`, and the breakpoint sits beside `type`. The computer use toolset, `computer_toolset_20260801`, takes the same three optional fields.